`DISABLE_UPDATES` is a Claude Code environment variable that blocks all updates when set to `1`, including the manual `claude update` and `claude install` commands. It is stricter than `DISABLE_AUTOUPDATER`, which stops only automatic background updates and leaves `claude update` working. Use `DISABLE_UPDATES` when you distribute Claude Code through your own channels and users should not self-update.

```json
{
  "env": {
    "DISABLE_UPDATES": "1"
  }
}
```

The example sets it under the `env` key of a `settings.json` file.